An in-house lawyer in Chicago needs a sworn statement from a plant manager and figures that the English restrictions on ghostwritten witness evidence have nothing to do with a US case. The brief-section-drafter skill, in the litigation-legal plugin of Anthropic's claude-for-legal GitHub repository, agrees only in part. It notes that US depositions, declarations and affidavits follow different rules from PD 57AC, which applies to trial witness statements in England & Wales and requires the witness's own words. The skill nonetheless says the same discipline applies in the US. Its reason is stated in one sentence: "A declaration in the declarant's voice that the declarant didn't write is a credibility problem at best." For the Chicago lawyer, that means the account should come from the plant manager, the person who is making the declaration.